Oliver, a photographer in Manchester, uses Claude Max to write captions and organize shoot notes. He assumed that his data always stayed in Britain until a friend suggested it might be handled abroad.

His friend has a point. Anthropic is a global company and may process data in different countries where it or its partners operate. This holds for consumer products such as Claude Free, Pro and Max, and for Claude Code used from those accounts. When data is transferred outside the EEA or the UK, Anthropic ensures protection through two means. Adequacy decisions cover transfers to countries that the European Commission recognizes as having adequate data protection standards. Standard Contractual Clauses (SCCs) are included in legal agreements with Anthropic's partners to ensure appropriate data protection standards.